Priya's quiz-night bot sends a run of Zoom chat messages from Windows: a styled question to everyone, then a plain follow-up. She wonders whether she can keep the same message-building object and how to start fresh for the second message.

The object is `IChatMsgInfoBuilder` in the Zoom Meeting SDK. The Windows chat example in the partner-built Zoom plugin, in Anthropic's knowledge-work-plugins repository, says the builder can be reused but `Clear()` should be called between messages. It lists three related methods: `ClearStyles()` clears all styles, `Clear()` clears all properties, and `Build()` builds the `IChatMsgInfo` object that the chat controller sends. Since `Clear()` resets every property, she sets the content, receiver and type again afterward.

```cpp
IChatMsgInfo* msgInfo = builder->Build();
if (msgInfo) {
    g_chatController->SendChatMsgTo(msgInfo);
}
builder->Clear();
builder->SetContent(L"Next question soon");
builder->SetReceiver(0);
builder->SetMessageType(SDKChatMessageType_To_All);
```